Changes reaching across hundreds of codebases once took Delivery Hero multiple days and were later finished in minutes, a Claude customer case study reports. Work of this kind, such as updating infrastructure configuration or refactoring, would otherwise mean an engineer opening every repository one at a time. Large changes within one codebase appeared too: Vice President of Platform Rodrigue Schäfer's team saw pull requests refactoring over 50 files in a single repository. The case study identifies many-repository tasks as a particular strength of Herogen, Delivery Hero's autonomous software delivery agent.